**How fast did new engineers ramp up on the Claude Code team, and how much of the code involved Claude?**

Fiona Fung, Director of Engineering for Claude Code and Claude Cowork, reported on both at Code w/ Claude SF 2026. Onboarding on her team was much faster than a year earlier, she said, and engineers were shipping real code within their first week. As for Claude's involvement, every commit on the team was Claude-assisted by default. She gave her own observation with a hedge: "I don't think I've seen a non-Claude-assisted commit in the last four months." Onboarding ramp time and Claude-assisted commits were two of the three numbers she told engineering leaders to track.